Seventy messages from live chat logs make up the test set for a camping-gear rental company's Claude-powered assistant. The owner has read them all and agrees that they match what customers ask. The developer is about to commit the file alongside the app's code.

One question remains. When an eval's inputs come from production data, the Claude API skill's build-eval workflow (`/claude-api build-eval`) makes storage part of the approval: the owner confirms being comfortable with this exact set living in the repository. The confirmation is about these seventy messages, and it happens at the same review where the owner judges whether they are representative.

The developer asks directly and holds the commit until the answer is yes. If the owner objects to some messages, the developer changes the set and shows it again before building further.